# Decision guide: does the attribute you need come from SDK spans or API spans?

Both the Anthropic SDK and the Claude API emit OpenTelemetry tool spans (`anthropic.tool_use`, `anthropic.mcp_tool_use`, `anthropic.custom_tool_use`; the last comes only from the SDK). Several attributes are limited to one source, so check before building a query.

**You want the tool's description or type.** Use SDK spans. `gen_ai.tool.description` repeats the description from the tool definition and is dropped when that description is empty. `gen_ai.tool.type` has the value `function`. API spans have neither.

**You want to know which MCP server a tool came from.** Use API spans. Among tool spans, only those that the API emits for MCP (Model Context Protocol) tools set `anthropic.mcp.server.name`. For the Messages API, the value is the `mcp_tool_use` block's `server_name`.

**You want to count tool uses that the permission policy allowed versus those it asked about.** Use API spans from Managed Agents sessions, the only place `anthropic.tool.evaluated_permission` occurs. It reads `allow` or `ask`.

**You want the thread of a tool use that the session tool runner ran.** `anthropic.session.thread.id` is set only on that runner's SDK spans. A missing value there is expected for the primary thread.

**You want to tell whether a Managed Agents session was involved.** Look for `anthropic.session.id`. Tool uses on the Messages API or in the Messages tool runner happen outside a session and don't have it.

**You want the toolset.** This depends on the model's `tool_use` block: `anthropic.toolset.name` is present when the block has a `toolset_name`, such as `computer`.